# Code review: emailing Verification Portal links from a nightly job

This Python change creates Claude API enrollment links, which end customers use to link a user profile to their Anthropic organization in the Verification Portal. `customers` and `send_email` are the application's own code.

```python
client = anthropic.Anthropic()

for customer in customers:
    action_url = client.user_profiles.action_urls.create(
        customer.profile_id,
        action={"type": "enroll_end_user"},
    )
    token = action_url.url.split("enrollment_token=")[1]
    link = "https://portal.anthropic.com/enroll?enrollment_token=" + token
    send_email(customer.all_staff_list, link)
```

**Timing.** A link is valid until the response's `expires_at`, about an hour after creation. An email sent overnight will probably be read after that. Move the call behind a button in the product so the link is created when the customer requests it.

**URL handling.** Splitting out the token and rebuilding the address depends on a format that can change. The response has `type` equal to `"user_profile_action_url"`, along with `url` and `expires_at`. Deliver `action_url.url` untouched.

**Recipient.** Whoever holds the link can use it until it expires, so a staff-wide list is too broad. Give it to an admin or owner of the customer's Anthropic organization, as no other role can link a user profile. Other members see **Admin access needed**, although they can switch to an organization where they do hold one of those roles.

**Repeat runs.** Each call produces a fresh link, and earlier links are not cancelled by it. If a link reaches the wrong person, creating another does not revoke the first. A single link can also be opened several times before expiry, so a customer who closes the tab can reopen it.

Suggested replacement:

```python
def enrollment_link(profile_id):
    action_url = client.user_profiles.action_urls.create(
        profile_id,
        action={"type": "enroll_end_user"},
    )
    return action_url.url
```